AWS needs a way to vouch to Anthropic that an account belongs to you before you request, by AWS CLI, zero data retention (ZDR) for the customers you serve on Amazon Bedrock. Outbound identity federation provides it, and enabling it comes ahead of the access request. An account where the feature was switched on earlier returns a `FeatureEnabled` error, which only signals that it is active. The command that enables it is:

```bash
aws iam enable-outbound-web-identity-federation
```